**Q: I think Claude Max can only be paid month to month, with no yearly option. True? How do the other plans bill?**

True. Max and Ultra bill monthly only. Claude Pro and Team offer both monthly and annual billing, and the two Enterprise plans, self-serve and sales-assisted, bill annually. Billing is listed as not applicable for Free.

For payment methods, every paid Claude plan accepts credit cards. ACH, a form of bank transfer, is available only on the two Enterprise plans, not on Team or any individual plan. Team and both Enterprise plans also allow adding seats midterm, an option that Claude's pricing page lists as not applicable to the individual plans.